# Troubleshooting: a scheduled run keeps asking about an internal site

**Applies to:** the built-in browser in Claude Desktop on third-party (3P).

**Symptom.** A scheduled task opens a site on the company's private network, such as `wiki`, and asks for approval before every action. The user has already added the site under **Allowed sites** and sees no such questions when working interactively.

**Cause.** Asking before each action is the normal behavior for private-network sites. Four exceptions can remove the questions in interactive work: **Allowed sites**, **Allow for this session** in threads of a project with a project chat, two Code session cases, and **Always allow** on the question in a Code session. A scheduled run honors just one case out of these, a Code session in bypass permissions mode.

**Checks, in order:**

1. Confirm the run is a Code session on the device in bypass permissions mode. The other Code session case, **Allow for this session**, doesn't apply in scheduled runs.
2. Confirm the user has interacted with the run. The exception begins only after the user starts it with **Run now**, sends it a message, or answers any of its prompts.
3. Verify the version is Claude Desktop 19.28495.1 or later.
4. Look at the address. It must be a private IPv4 address, a single-label name like `wiki`, or a name with an ending for local networks, such as `.local`, `.internal`, `.lan`, or `.intranet`.
5. Ask the admin about `mcpPersistentAlwaysAllowEnabled`. When it is `false`, all four exceptions are off, bypass permissions mode included.

A run that started on its schedule and that nobody has touched continues to ask before each action on the site.